The **Organization settings > Models** page on claude.ai lets an admin disable a model, which sets an organization model restriction; Enterprise plans use it to keep a model out of Cowork and unified Claude conversations. Some models can't be turned off there: the page has no switch for Haiku models, and none for a model that isn't generally available. It also offers no per-product control, so a model can't be disabled on this page for one product alone.